# Hooks and permission callbacks in version 0.1.74 of the Claude Agent SDK for Python

A hook is a callback tied to an event in an agent session, such as PreToolUse, PostToolUse or Stop. A separate callback, `can_use_tool`, handles permission requests for tool calls. Version 0.1.74 extended each stage of a tool call.

## Before the tool runs

`PreToolUseHookSpecificOutput.permissionDecision` gained the `"defer"` decision. The same release placed a new dataclass, `DeferredToolUse`, on `ResultMessage.deferred_tool_use`. With these two pieces the Python SDK reached parity with the TypeScript SDK's round trip for deferred tool use.

## When permission is requested

The context type for `can_use_tool` callbacks, `ToolPermissionContext`, received five fields: `decision_reason`, `blocked_path`, `title`, `display_name` and `description`. They gave applications the material for richer permission prompts.

## After the tool runs

`PostToolUseHookSpecificOutput` gained `updatedToolOutput`. A post-tool hook could use it to replace a tool's output before that output reached the model, and the replacement applied to any tool rather than to MCP tools only.

## Observing the events

The release also added `include_hook_events` to `ClaudeAgentOptions`, the equivalent of `includeHookEvents` in the TypeScript SDK. Once it is set, the CLI emits hook events and the message stream yields each one as a `HookEventMessage`.

```python
from claude_agent_sdk import ClaudeAgentOptions

options = ClaudeAgentOptions(include_hook_events=True)
```

The `"defer"` decision and `updatedToolOutput` are values that a hook returns. `include_hook_events` serves the code that consumes the stream and wants to see PreToolUse, PostToolUse, Stop and other events as messages.